**Saved environment (Claude Desktop, Code tab)**

A saved environment is an entry in the environment selector of Claude Desktop's Code tab. It records where Claude runs, so later Claude Code sessions can start in the same place. When the entry is a local or SSH environment, it also holds the folders Claude works in. Saved local and SSH environments belong to the Code tab's current layout. If none are visible, check which layout you have and how to get the current one.